The Colorize Photos plugin for Claude, which colorizes black and white photos, is made up of two parts. One is a connector called Megascenes Colorize Photos, which links to megascenes.com. The other is a skill named colorize-photos, which is meant to be used when a person asks for a colorized photo.